**Q: Partial credit in the Claude Cookbook RAG eval?**

Not when something critical was missing. The LLM judge in the Retrieval Augmented Generation (RAG) guide (July 2, 2024), Claude 3.5 Sonnet in the recorded run, gave a true or false verdict after comparing each generated answer with a reference answer. Partially correct answers were marked false when they lacked a critical element of the reference.

Two cases show this. One answer described only one of two expected ways to specify API parameters in the CLAUDE function, omitting the per-cell "api_key", and it failed. Another explained how a pretrained model differs from the Claude assistant but left out RLHF (reinforcement learning from human feedback), and it failed too.